An engineer on a podcast-transcript summarizer has budgeted a week to write a mapping layer. Her plan is to rename every field in her Claude call logs so that the team's monitoring tool will display them as AI model activity and stop showing them as anonymous web calls.

She may not need that layer. With OpenTelemetry tracing, the Claude API and the Anthropic SDK emit spans, each one a single step in a request's trace, such as a model request or a tool use. Those spans carry attributes from the GenAI semantic conventions, published at https://github.com/open-telemetry/semantic-conventions-genai. An observability platform that supports these conventions can recognize the spans with no extra setup. The condition matters: the benefit applies to platforms that support the conventions, so her first step is to check whether her team's tool does. After that, she enables SDK tracing, API tracing, or both.